**Placing newcomers in their groups on arrival**

At a retail chain with a Claude Enterprise organization, Dmitri keeps a spreadsheet of who has been invited. Each morning he checks who has joined and then sorts those people into their department's access groups.

The Claude API's Create Invite endpoint, `POST /v1/organizations/invites`, can remove that second step. Its optional `rbac_group_ids` parameter is an array of IDs of RBAC (role-based access control) groups, with at most 100 items. The groups are assigned to the user when the invite is accepted.

```json
{
  "email": "user@example.com",
  "role": "user",
  "rbac_group_ids": ["<group-id>"]
}
```

Two conditions apply. A non-empty array is accepted only for a Claude Enterprise organization with RBAC groups, and the key must carry the `write:rbac_groups` scope. A group with an attached role that grants owner access is refused with the 400 error `rbac_group_grants_owner_access`.